**Q: Which Claude API resources make sense to manage from the shell with `ant`, and which commands will I end up running most?**

Use the Anthropic CLI (`ant`) for the control plane, meaning the relatively static resources you set up and then mostly leave alone: agents, environments, skills, vaults and files. You touch these once per deploy, or ad hoc when something needs checking. The typical calls are `ant apply` to sync your definitions, `list` and `retrieve` to inspect what exists, `archive`, and the `--debug` flag when troubleshooting. Sessions and events are the contrast case. They are created and consumed on every task or turn, so they suit an Anthropic SDK inside your application code.